**Practice problems on Claude Managed Agents, with solutions**

All four problems assume the Claude Managed Agents beta.

**Problem 1.** A developer using the CLI wants to see events while they are being generated. Which option is needed, and can the previews be listed the next day?

*Solution.* The stream connection, either session-level or per-thread, opts in with `--event-delta`. The parameter is `event_deltas`, written `event_deltas[]` in curl, `eventDeltas` in Java and PHP, and `EventDeltas` in C# and Go. The previews cannot be listed later, because the server never writes `event_start` or `event_delta` to the session's event history.

**Problem 2.** An application sends a `system.message` event with turn 4. Does it still matter in turn 9?

*Solution.* Yes. The event appends privileged system-level context that covers the turn it accompanies and all turns after it. This assumes the primary model supports it; otherwise the API rejects the event with `model_does_not_support_mid_conversation_system`.

**Problem 3.** With dynamic workflows turned on, run A pauses at the session's budget and run B pauses after an interrupt. Both resume later. Which status events should be expected?

*Solution.* Run A gets `workflow_run.status_idle` for the pause and a fresh `workflow_run.status_running` when it resumes. For run B, either event may be missing.

**Problem 4.** What drives a `self_hosted` environment, and which `ant` command do its flags belong to?

*Solution.* Prebuilt workers drive it, and their CLI flags belong to `ant beta:worker`. They also have environment variables, filesystem paths and SDK helper options.